**Q: List call with view=full only gives me 20 results. Why?**

Twenty is the cap. In the Claude API's beta memory store endpoints, a list operation returns at most 20 items per page when the `view` query parameter is `full`.

The `view` parameter determines whether each `memory` or `memory_version` in the response includes its `content`. List operations default to `basic`, so you meet this particular limit when you ask for `full` explicitly. With more than 20 items to read, expect them to be spread over several pages. When you only need the content of one known version, `GET /v1/memory_stores/{memory_store_id}/memory_versions/{memory_version_id}` fetches it, and that retrieve call defaults to `full`.